The "most proximal prerequisite" assumption appears in rule R8 of the English language arts reference for Anthropic's `k12-lesson-differentiation` skill. Without formative data, Claude is told to assume that the below-level student has gaps in the closest prerequisite for the lesson's primary literacy skill. For comprehension-focused lessons, that prerequisite is vocabulary and fluency. For writing-focused lessons, it is organizational and sentence-level structure.